**UUIDs or SHA-256 hex digests as batch request IDs for Claude: allowed?**

Both pass. In the Message Batches API, each request's identifier, `custom_id`, has to match this pattern:

```
^[a-zA-Z0-9_-]{1,64}$
```

That allows 1 to 64 characters, drawn only from alphanumeric characters, hyphens and underscores. A hyphenated UUID is 36 characters long and fits with room to spare. A SHA-256 hex digest is exactly 64 characters, so it sits at the limit, and adding a prefix such as `doc-` pushes it over. A readable name like `my-first-request` also works. An empty string fails, as does any value containing a space, a period or an accented letter, because none of those is in the pattern's character set.